**I'm swapping Anthropic's built-in tool search tool for my own embeddings search. I logged a built-in response and planned to have my code emit the same nested result structure. Any catch?**

Yes, that structure isn't yours to produce. The `tool_search_tool_result` block, with its nested `tool_search_tool_search_result` object, is a server-side format used internally by the Claude API's built-in tool search. A custom client-side implementation always answers with the standard `tool_result` format and places `tool_reference` blocks directly in `content`:

```json
{
  "type": "tool_result",
  "tool_use_id": "toolu_your_tool_id",
  "content": [{ "type": "tool_reference", "tool_name": "discovered_tool_name" }]
}
```

Both formats carry `tool_reference` blocks, which are pointers to tools by name, and the API expands them the same way. Only the wrapper differs. Every referenced tool needs a definition in `tools`.